**Inside the conversation or apart from it in Claude Code**

When a task is handed off in Claude Code, carried out independently in its own isolated context, and reported back as results, the feature at work is a subagent. When extra instructions instead become part of the context that the ongoing conversation already has, giving Claude more knowledge right there, the feature at work is a skill.